**How to Set Up and Start Using the SAP HANA CLI Plugin**

The SAP HANA CLI plugin brings 150+ SAP HANA database tools into Claude Code over the Model Context Protocol (MCP). It works with on-premise SAP HANA databases as well as SAP HANA Cloud.

**Step 1: Install the plugin.** Its Claude marketplace listing is at claude.com/marketplace/plugins/sap-hana-cli.

**Step 2: Configure connection credentials.** After installation, you supply the credentials for your SAP HANA connection. The plugin checks `default-env.json`, `.env` and other standard sources. To set up the connection interactively instead, run:

```
npx hana-cli connect
```

**Step 3: Ask Claude in natural language.** The marketplace listing offers these example requests:

- "What tables exist in my HANA database?"
- "Show me the most expensive SQL statements"
- "Export the PRODUCTS table to CSV"
- "Profile data quality for the ORDERS table"
- "Compare schemas between DEV and PROD"
- "List all user privileges and run a security audit"
- "Check system health and memory usage"
- "Generate a CDS entity definition for my table"

**Step 4: Know what stands behind a request.** The request about privileges and a security audit, for instance, matches the plugin's security tools. Those tools cover three areas: user and role management, privilege analysis, and audit logs.